# Design note: hybrid retrieval with semantic and lexical search

**Context.** This note describes the retrieval design taught for retrieval-augmented generation (RAG) pipelines in Anthropic's Claude with Google Cloud's Vertex AI course. A pipeline with semantic search as its only retriever has a known weakness. Because that kind of search focuses on meaning rather than exact matches, it sometimes misses a term that the query needs verbatim, and its results are not always the best available.

**Design.** The user's question goes to two searches that run in parallel, followed by a merge.

| Component | How it works | Purpose |
|---|---|---|
| Semantic search | Embeddings and vector databases | Meaning-based matching |
| Lexical search | Classic text search | Exact term matching |
| Merge | Combines both result sets | Better coverage |

The lexical side uses the BM25 (Best Match 25) algorithm. The merge step produces one result set that is more comprehensive.

**Rationale.** Each search supplies something distinct. Semantic search contributes contextual understanding, and BM25 contributes the precision of matching exact terms. The hybrid approach keeps both instead of trading one for the other.

**Interface.** In the course's Python code, the BM25 implementation is `BM25Index`, and it provides the same API as the semantic search system. Documents enter either system through `add_document()`, and queries go through `search()`. That shared pair of methods is what makes it straightforward to query both systems in parallel and combine what they return.